**Q: I'd guess that running Claude Code in auto mode adds a bit of overhead. True?**

It may. Anthropic says auto mode may have a small impact on three things: token consumption, cost, and latency for tool calls. Auto mode is the Claude Code permissions mode in which Claude makes permission decisions on your behalf and a classifier reviews each tool call before it runs. Anthropic words the overhead as a possibility and characterizes it as small. If you run long tasks in auto mode, token use, spend, and the time that tool calls take are where any difference would appear.